**One failing rep as a sign of lost delegation**

A single failed rep among several repeated runs of a task was how one side effect of folding appeared in an example run. The mechanism: after a subagent is converted into a skill and tools, the main agent holds tools that remaining subagents may also begin their work with. Having a lookup available, it can handle a question from a neighbouring domain on its own instead of delegating, and it does so with less information than the specialist would have collected. The example run and the explanation come from Anthropic's single-agent-loop-kit.